**Why doesn't my slash command execute inside /loop in Claude Code?**

*I scheduled `/verify` with `/loop` and it never ran. I thought anything that starts with a slash would work.*

A scheduled fire of `/loop` only runs skills that Claude is allowed to invoke on its own. The bundled `/verify` skill is marked `disable-model-invocation: true`, so it arrives as plain text.

Four categories reach Claude as plain text instead of executing:

- built-in commands such as `/permissions`, `/model`, or `/clear`
- skills marked `disable-model-invocation: true`, including `/verify`
- skills withheld from Claude by a `skillOverrides` setting or by a `Skill` deny rule
- MCP prompts such as `/mcp__github__list_prs`

Check your command against this list before you schedule it.